**Oversized documents, related documents and missed details**

Legal work on the Claude API often involves a document too long for Claude's context window, or many related documents that need one combined summary. In both situations it is essential to split the text into chunks, summarize each, and combine the results. A shorter agreement that fits in context can be summarized in one pass, though chunking often surfaces important details that the one-pass summary left out. The technique that serves all three situations is meta-summarization.